A charity's grant portal releases funds through a custom tool. The agent passes a field such as `approved_by` along with the grant ID, and the backend saves that field as the approval and pays. An auditor asks who actually agreed, and the only evidence is text that the agent supplied.

In a Claude Managed Agents session with async tools (beta, header `managed-agents-2026-04-01`), where scripts make the agent's tool calls, a custom tool that takes a risky step should rely on approval records filled from the approver, never from anything that the agent sends. Here the trustee's click in the portal writes the record, and the tool only reads it. In the charity's own Python code:

```python
def on_trustee_click(grant_id, trustee):  # triggered by the approver
    approvals[grant_id] = trustee

def release_funds(grant_id):  # the custom tool's handler
    if grant_id not in approvals:
        return "Not approved"
    return pay_grant(grant_id)
```